A pilot project at a manufacturing company has wrapped up, and the Admin wants its Workspace back under the organization's zero data retention after months of 30-day retention. He wonders whether he has to delete the Workspace and build a new one.

In a Claude API organization that uses zero data retention, retention can be turned off again from the Claude Console's **Data retention** page at platform.claude.com/settings/privacy. Two things need checking first. If the Workspace uses customer-managed encryption keys, retention can't be turned off. If a program on the Workspace requires retention, turning retention off removes that program. He should also expect requests from that Workspace to Covered Models such as Claude Fable 5.1 to return an error again, since they need 30-day retention unless Anthropic has expressly authorized them under zero data retention.